A hidden comment on a Security posture attestation in claude.ai is a written answer that was saved before data-handling settings began preventing the organization from saving comments. The settings of a HIPAA-ready Enterprise plan are one kind that can block comments. Anthropic keeps the earlier comment stored, but the Security posture page hides it. When someone attests to the same security control again, the page usually refuses to save, in order to protect that comment.